For a solar installer's quoting tool, Claude writes code that calls `simulate_roof_yield`, a custom tool that needs a long time. The developer answers the call with `status: "running"`, planning to deliver the numbers afterward, and gets a 400 error from the Claude Messages API: ``a `tool_result` for a call made by a program``.

Calls made from code that Claude wrote belong to programmatic tool calling, and such a call can't be async, so a running result is refused.

To keep a slow tool clear of this error, have Claude call it directly. Either omit the `allowed_callers` field from the tool's definition or set it this way:

```json
"allowed_callers": ["direct"]
```

A direct call can be async, so the simulation can answer with a running result first. A request that holds a running result also needs the wait tool in `tools`.